# Migration memo: moving a shipment parser from Java to Go

**Current state.** The parser calls Claude Opus 5.6 with JSON outputs, the Claude API feature that constrains a reply to a JSON schema. In the Java SDK a class stands in for the schema:

```java
AnthropicClient client = AnthropicOkHttpClient.fromEnv();

StructuredMessageCreateParams<Shipment> params = MessageCreateParams.builder()
    .model(Model.CLAUDE_OPUS_5_6)
    .maxTokens(1024)
    .addUserMessage("Extract the shipment: order A17 goes to Lisbon, signature needed.")
    .outputConfig(Shipment.class)
    .build();

StructuredMessage<Shipment> response = client.messages().create(params);
```

`Shipment` is a top-level class; a `static` nested class would also be acceptable.

**Change 1: beta status.** Go offers two routes. A struct can serve as the schema, but that feature is in beta and runs through `client.Beta.Messages.New`. The stable `client.Messages.New` needs a raw JSON schema instead. The team has to settle whether this service may depend on a beta feature before the port begins.

**Change 2: parameter types.** On the struct route the request is assembled from beta types: `anthropic.BetaMessageNewParams` for the parameters, `[]anthropic.BetaMessageParam` for the message list, and `anthropic.NewBetaUserMessage(anthropic.NewBetaTextBlock("..."))` for the user turn. The struct's fields carry JSON tags:

```go
type Shipment struct {
	OrderID         string `json:"order_id"`
	City            string `json:"city"`
	SignatureNeeded bool   `json:"signature_needed"`
}
```

**Change 3: schema handling.** The two SDKs treat the derived schema differently. Java validates it locally and rejects any constraint that the API does not support, without transforming the schema. The Go SDK, on the beta route, generates the JSON schema from the struct and transforms it. The Java rejection behavior therefore should not be assumed to carry over to the ported code.